# Two experiments compared: when extra input hurt Claude's accuracy, and when it only cost money

Anthropic measured two kinds of bulky input on the Claude API. Both inflated the bill, yet only one damaged the answers.

**Bulky data.** The first experiment posed 25 aggregate questions (sums, filtered counts, group-bys and a date filter) about a 1,862-row public CSV, scored against pandas. Placed in the prompt, the table meant about 91,000 input tokens per request. Claude Sonnet 5 then answered 7 of 25 correctly for $5.01. Once the file was uploaded through the Files API and queried with code execution, the score was 25 of 25 for $0.40, about a twelfth as much. The pattern repeated with Claude Opus 5, and prompt caching was off in both approaches.

**Bulky tool definitions.** The second experiment, on an earlier Claude model, gave a two-tool triage agent a growing catalog of real definitions from public MCP servers. Definitions count as input on each turn, and a handful of MCP servers can supply hundreds. Loading them all pushed the run from $0.55 to $1.02 at 502 tools, in step with the schema tokens sent. Accuracy stayed in the same range whether the extras were loaded or deferred behind tool search, which loads a definition only on demand. No wrong tool was ever called.

**Applying the contrast.**

- Wrong figures from a pasted table call for the Files API with code execution, which improved correctness and cost together.
- A large tool catalog calls for deferral as a way to spend less. At up to 502 tools on that earlier model, there was no correctness problem for deferral to solve.